**Claude Tag answers from a page that it can't fetch**

A member of a Slack channel may see Claude use information about a page in one reply and then report that fetching the page failed. Both can be true in Claude Tag, because two independent paths are involved. Fetching depends on the channel's network access, which denies hosts unless something allows them. The answer came through the other path, web search, which keeps working whatever the network rules are. An admin who turns on web search in claude.ai admin settings leaves channel network access as closed as it was.